**Trying to recover a lost token**

Omar, a data engineer, misplaced a service token. He remembers that a teammate gave the same token to Claude for use in their Slack workspace, so he hopes to read the value back from there.

That plan will not work. The token lives in a Claude Tag Bundle, a named set of access that Claude can use in a Slack channel or workspace, covering connectors, Plugins, repositories, credentials, and domains. In the Claude API's beta organization API, the List Bundle Credentials endpoint returns a Bundle's credentials without any secret. Omar can use it to see which credentials the Bundle has, but the secret values are left out.

Calling Get Bundle (`GET /v1/organizations/claude_tag/bundles/{bundle_id}`) does not help either, because that endpoint does not return what the Bundle grants at all. Omar has to obtain the token from somewhere else.